Programmatic tool calling is a Claude developer platform feature in which one of the developer's own tools is marked with `allowed_callers`. Claude can then write a single piece of Python that calls the tool many times from the code execution sandbox, rather than making one trip through the model per call. Those calls still arrive at the developer's process as ordinary `tool_use` blocks, many at once. The model receives only what the script prints.